Voyage AI by MongoDB is an embeddings provider that Claude Platform developers can use, since Anthropic does not offer an embedding model of its own. Its models turn text into embeddings, numerical representations that make semantic similarity measurable. They do this with neural networks that capture and compress semantic context, much as generative models do. Voyage AI's researchers optimize every component of the embedding process. Those components include the model architecture, the data collection, the loss functions, and the selection of the optimizer.